**When the cloud is not the reason a Claude feature is missing**

Some limits come from the type of organization instead of the provider. A team in a CMEK organization that picks a Claude Mythos or Claude Fable model loses two features: structured outputs and strict tool use. The provider is not the cause, since both features are generally available (GA) on all five platforms, namely the Claude API, Claude Platform on AWS, Amazon Bedrock, Vertex AI and Microsoft Foundry.